**No Safety Cases arriving? Check this setting**

If reviewers for an Enterprise Frontier Safeguards (beta) workspace on Claude Platform have received no Safety Cases from Anthropic, confirm that a delivery route exists. Ask whether your organization has access to the Safety Cases API, and look at whether a bucket is selected under **Safety Case and Transcript storage**, a choice that can still be made after setup. With no API access, nothing reaches the team while that setting remains at **Not copied to your storage**.